When Claude attempts a tool call that a `deny` rule refuses, a user-installed Claude Code mod (a plugin running its own code inside the session) can't approve it by default. This precedence holds only where `sec-default@builtin`, the built-in guard, is loaded, and it concerns Claude's calls; a mod's own calls, such as `$.fs.read`, can skip permission rules. An organization that wants users' mods to be able to approve some of the denied calls sets `allowModsToOverrideDenyRules`.